Rafael builds control software for lab instruments. He would like Claude to edit files in his repository, commit changes, restart a Docker container, and talk to a device plugged into his workstation. Everything involved lives on that one computer.

His list points to an MCP Bundle (MCPB) over a remote connector. An MCPB is a `.mcpb` archive whose MCP server runs locally over stdio once Claude Desktop installs it, whereas a remote connector runs on a developer's servers via HTTPS. MCPB is the choice for direct filesystem access for code editing and Git operations, for integration with locally installed tools such as Docker, IDEs, and databases, and for hardware integration and desktop application control. Rafael writes a stdio MCP server covering those tasks, runs `mcpb init` and `mcpb pack`, and double-clicks the file.